An LLM gateway that gets a call every five minutes from one Claude Desktop user may be serving someone who has **Settings > Usage** open in the active window, since the page fetches limits once on opening and then at that interval. App start, a return to the app, a limit reset and Claude's replies produce calls too. All of them go to `GET /api/oauth/usage` under the gateway's base URL. Users on a static API key or the `x-api-key` auth scheme generate none.